Claude Desktop on 3P, the configuration in which Claude Desktop runs inference through a third-party provider chosen by the organization, stores work on the device. Conversation history, projects, and memory all live on the user's computer. Local storage does not mean local processing, however: prompts, responses, files, and tool outputs still go to the organization's inference provider, such as Amazon Bedrock or Microsoft Foundry.